A small team sells a contract-drafting app built on the Claude API. Each month it totals every customer's Claude usage and invoices it back by hand, and larger customers keep asking to pay through their own Claude organization.

Linked billing on Claude Platform fits this case. Launched in beta on November 17, 2026, it lets an app's customers pay for the Claude usage in that app through their own Claude organization. It works for customers whose organization pays Anthropic directly for API usage.

The team uses the beta header `user-profiles-billing-2026-10-01`. Once a customer links their organization, the app sets `billing_policy` on each `/v1/messages` or `/v1/chat/completions` request to choose who pays. Because the choice is made on every request, the app decides the payer call by call.